**Removing the fast mode header: check the model first**

When fast mode left research preview for Claude Opus 5.5 on October 15, 2026, the change did not cover every Opus model on the Claude API. An application that sends fast mode requests to several models cannot drop the beta header everywhere. Claude Opus 4.8 and Claude Opus 5 stayed in research preview for fast mode, so each fast mode request to either of them must continue to carry the beta header named `fast-mode-2026-02-01`.